Ibrahim has written a small database helper program and wants to ship it inside his Claude Code plugin. His draft hard-codes a path from his own laptop and includes his connection string, so it works for nobody else.

A plugin can define the helper as a bundled stdio MCP (Model Context Protocol) server, one launched by a command. The definition goes in `.mcp.json` at the plugin root:

```json
{
  "mcpServers": {
    "database-tools": {
      "command": "${CLAUDE_PLUGIN_ROOT}/servers/db-server",
      "args": ["--config", "${CLAUDE_PLUGIN_ROOT}/config.json"],
      "env": {
        "DB_URL": "${DB_URL}"
      }
    }
  }
}
```

Here `database-tools` is the server key. The `${CLAUDE_PLUGIN_ROOT}` placeholder resolves to the plugin's installation directory, which removes the laptop path from `command` and `args`. The `env` entry refers to `${DB_URL}` in place of a literal connection string. Claude Code starts the server automatically when someone enables the plugin.